**In our app the user signs in halfway through a chat, so we only learn which memory store is theirs after the Managed Agents session exists. I planned to call `sessions.resources.add()` at that point. Any catch?**

That plan won't work. `sessions.resources.add()` does not accept the `memory_store` type, so a memory store (the public beta feature of Claude Managed Agents that persists text files across sessions) can't join an existing session. Stores attach at session create time only, through the `resources[]` array.

Work out the user's store first, then create the session. In Python:

```python
session = client.beta.sessions.create(
    agent=agent.id,
    environment_id=environment.id,
    resources=[{"type": "memory_store", "memory_store_id": store.id}],
)
```

If a session is already running without the store, getting the store mounted means creating a new session that lists it.